**New to this. Once I write a practice bar essay with the claude-for-legal plugin, what is Claude looking at when it grades?**

Four things, according to the `/law-student:bar-prep-questions` skill in the law-student plugin of Anthropic's claude-for-legal repository. Issue spotting comes first: which issues you caught and which you missed. Next are rule statements, checked for accuracy and completeness. Analysis is the third criterion, and the test is whether you applied the rule to the facts or merely restated both. Last is organization: whether the essay follows IRAC/CRAC or an equivalent structure for laying out a legal answer, and whether it is readable.